**Multiple trials with variance reported**

"Multiple trials with variance reported" is a harness requirement for evals on the Claude API. The runner must be able to execute each case several times, each repetition being a rep, and the numbers it reports must carry intervals. One rep yields only a point estimate with no error bar. When two variants differ by less than the spread seen from run to run, the difference is not meaningful.